`claude_artifact_invite_created`, `claude_artifact_invite_accepted`, `claude_artifact_invite_revoked` and `claude_artifact_invite_role_updated` are activity types in the Claude Compliance API, returned by `GET /v1/compliance/activities`. Together they cover invitations to an artifact for people outside the organization: sending one, accepting one, withdrawing one and changing its access level. Each of the four is recorded in the organization of the artifact's owner.